Overnight logs at a freight analytics firm show the same failure: Claude's agent starts a long route calculation in a worker thread, the Claude API is briefly overloaded, and the program exits with the calculation still in progress. The retry count on the client is the setting to change. Anthropic's SDK client retries a failed request 2 times by default. A loop for async tools, which run slow work in the background and report to Claude later, can ask for more attempts when it creates the client. In Python:

```python
import anthropic

client = anthropic.Anthropic(max_retries=10)
```

With `max_retries=10`, a failed request is retried up to 10 times, so a short overload doesn't end the loop while a tool call is running.